**How to read Claude API response headers with the Anthropic SDK**

Headers on a Claude API response hold details such as `anthropic-organization-id` and `anthropic-workspace-id`. To reach them, use your SDK's raw-response accessor, the mechanism that exposes the response headers.

| SDK | Way to read headers |
| --- | --- |
| Python | `with_raw_response` |
| TypeScript | `.withResponse()` |
| Java | `.withRawResponse()` |
| C# | `WithRawResponse` |
| Go | `option.WithResponseInto()` |
| PHP | `->raw` |
| Rust | `.with_response()` |
| Ruby | middleware |

Ruby is the exception, because it reads headers through middleware instead of an accessor.

**If you only need the request ID of a successful call,** check first whether your language offers a shortcut. Python and TypeScript response objects have `_request_id` at the top level, and Rust has `request_id()`. Developers using C#, Go, Java, or PHP get the ID through the accessor in the table. Ruby developers use the same middleware that reads the other headers.

**If you run on Claude Platform on AWS,** use the accessor to pick up `x-amzn-requestid` too. Responses on that platform contain two IDs with separate jobs. Search CloudTrail with `x-amzn-requestid`, the primary AWS request ID that CloudTrail indexes. Give Anthropic support the secondary ID from the `request-id` header when you open a ticket.